Henrik leads delivery at a design consultancy where junior staff can see some projects and not others. Before letting the team use an AI assistant with their agency software, he asks two questions: will it show current information or a stale copy, and could a junior designer see more through chat than through the app? The listing for the Productive connector on the Claude marketplace answers both. It states that "Claude works with your live data and respects the same permissions you have in the app." So, by the vendor's account, Claude reads and changes the real Productive workspace as it stands, and each person's access through Claude matches what that person is permitted in Productive itself.